**Is Claude Platform on AWS something I reach with the Bedrock package in C#? And where does the workspace ID go?**

It has its own package. For Claude Platform on AWS, the Anthropic C# SDK provides the `Anthropic.Aws` NuGet package and the `AnthropicAwsClient` class, available in beta. `Anthropic.Bedrock` is a separate package, meant for Amazon Bedrock.

```bash
dotnet add package Anthropic.Aws
```

You have two ways to supply the workspace ID. In code, set the `WorkspaceId` property on the `AnthropicAwsClient`. Outside code, set the `ANTHROPIC_AWS_WORKSPACE_ID` environment variable. Either approach tells the client which workspace to use.